**Q: Our RFQ package is missing a few items and the supplier emails are held. Shouldn't Claude for Manufacturing have labelled the package HELD as well? It looks like a bug.**

That labelling is intended. In the `supplier-quote-request` skill, the HELD label, which marks a draft that something still blocks, applies to supplier emails only. The RFQ (request for quote) package always keeps this header:

```
=== SUPPLIER RFQ PACKAGE — SENDABLE ===
```

The skill gives its reason: the buyer releases the package at its own gate, and the package's missing items are listed outside it. To see what the package lacks, read that separate listing, since the header will not change to reflect it. The emails can be held while the package header stays as shown.